**Status `connected`, correct profile, still 403 `user_profile_billing_not_authorized`. Escalate to Anthropic now?**

Rule out two things first. Both apply to Claude Platform's linked billing beta.

Check the connection's age. A new one usually works immediately, but it can need about 10 seconds after the OAuth code exchange. If yours is that recent, wait until roughly 10 seconds have passed since the exchange and send the request one more time.

Next, check the token. A customer's access token works only for the connection that issued it, so a token left over from an earlier connection can be refused even after a relink. Switch to the new connection's token.

When neither explains the refusal, send a refused request's ID to Anthropic support, or to your Anthropic account team if you have one.